**Q: What stops factories from going "smart"?**

Anthropic's Code Modernization Playbook identifies three obstacles in manufacturing. Proprietary automation code creates vendor lock-in, which the playbook says prevents Industry 4.0 adoption and smart factory initiatives. Legacy systems designed for isolated production lines cannot integrate with the modern enterprise planning and optimization tools that could reduce waste and improve efficiency. Finally, manufacturers that are unable to collect and analyze real-time production data cannot implement predictive maintenance, which could prevent costly downtime.

These problems are why the playbook lists manufacturing among the sectors ripe for disruption, alongside financial services, healthcare and pharma, and retail.